**If I assign an empty struct to a nested field, Claude's API receives `{}`, right? Using the Go SDK from Anthropic.**

It receives nothing for that field. Request fields in the Anthropic Go SDK follow the `omitzero` semantics that `encoding/json` has in Go 1.24+, and under those semantics a struct at its zero value counts as omitted. Writing out the empty literal has the same effect as never mentioning the field. With illustrative types:

```go
p := anthropic.ExampleParams{
	ID:     "id_xxx",
	Origin: anthropic.Origin{}, // zero value, considered omitted
}
```

`Origin` isn't serialized here. The one struct that behaves differently is a required `time.Time`, which is sent at its zero value. To confirm the presence of any `omitzero` field in your own code, pass it to `param.IsOmitted(any)`.